**How can I see which fields a create-agent request takes for Claude Managed Agents on Amazon Bedrock without guessing?**

Look at the SDK's parameter types. In the Amazon Bedrock beta, the Claude Managed Agents resources (agents, sessions and memory stores) come with their own types, and those types show the fields of each request.

For creating an agent, the type is `BedrockAgentCreateParams`. Some languages use a longer or different name:

- **C#:** `Anthropic.Models.Beta.Bedrock.Agents.BedrockAgentCreateParams`
- **Go:** `anthropic.BetaBedrockAgentNewParams`
- **Java:** `com.anthropic.models.beta.bedrock.agents.BedrockAgentCreateParams`

Note the Go spelling, which starts with `BetaBedrock` and ends in `NewParams`, where the others end in `CreateParams`.